**Questions and answers: Flexport's Claude marketplace plugin**

*Where is it listed?* Flexport appears as a plugin in the Claude marketplace. Its page is claude.com/marketplace/plugins/flexport, where the option to add it is labelled "Add to Claude".

*What tagline does the Flexport listing carry?* The line reads: "Make global trade so easy that there will be more of it."

*Which tools deal with shipments?* The plugin includes two shipment tools, `track_shipment` and `browse_shipments`.

*Does any tool name refer to users?* One does. The tool `list_active_company_users` is included alongside the shipment tools.

*Which tool names mention quotes?* Three of the six quote and pricing tools do. Two refer to quote requests, `rates_browse_quote_requests` and `rates_get_quote_request_details`, while `rates_get_quote_details` refers to a quote without the word "request".

*Which tool names mention instant prices?* Two of the quote and pricing tools do. The shorter name is `rates_search_instant_price`. The longer one, `rates_evaluate_total_price_from_instant_price_search`, also contains the words "total price" and is the longest identifier in the plugin's tool list.

*What is the sixth quote and pricing tool?* It is `rates_request_rate`, the only one of the six whose name mentions neither a quote nor an instant price. Like the other five, it begins with the prefix `rates_`.